An accountant sees a blank where a colleague's daily cap should be and concludes that the colleague can spend without any ceiling. That conclusion may be wrong.

The figure comes from `items.amount` in the `anthropic_beta_effective_spend_limits` data source of the Anthropic Terraform provider (public beta). It holds the effective limit as a non-negative integer decimal string in the minor unit of the row's `currency`. For USD the unit is cents, so `"5000"` is $50.

A `null` amount means only that no limit applies for that row's `period`. Each period resolves independently, so another period may still cap the member. A `null` on the daily row says nothing about the weekly or monthly limit, and the accountant has to check the member's other periods before calling anyone uncapped.